**Q: What are the basic building blocks I need to understand in Claude Managed Agents?**

A: There are four core primitives.

- **Agent** (IDs start with `agent_…`): a reusable, versioned config made of the model, system prompt, tools, MCP servers, skills and a multiagent roster.
- **Environment**: where sessions run, either an Anthropic cloud sandbox or self-hosted. It is not versioned.
- **Session** (IDs start with `sesn_…`): one running agent instance in an environment, which holds the conversation history and the sandbox state.
- **Events**: bi-directional messages. The client sends `user.*` and `system.*` events and receives `agent.*`, `session.*` and `span.*` events.

Of the two configuration primitives, the agent keeps versions and the environment does not.